**If I ask for a minimalist interface, does the frontend-design skill still expect piles of animation code?**

No, it ties the amount of code to the look being pursued. The frontend-design skill in Anthropic's November 19, 2025 article on creating Skills tells Claude to match implementation complexity to the aesthetic vision. A maximalist design calls for elaborate code with extensive animations and effects. A minimalist or refined design calls for restraint and precision, with careful attention to spacing, typography and subtle details. As the skill puts it, "Elegance comes from executing the vision well."